**Claude Tag result forms**

Claude Tag, which is Claude working inside a team's Slack channels, delivers each session's result in the thread where it was asked and picks the form that fits the work. There are four:

- A reply: an answer, list, or summary sent as a Slack message, for questions and short results.
- A file or chart attached to the thread, for data, images, and generated documents.
- A page kept current: either of the forms above edited in place over time, for digests, indexes, and standing reports.
- A hosted page on claude.ai, for dashboards, prototypes, and reports.